`read:claude_tag` and `write:claude_tag` are the two scopes that matter for Bundles (named sets of access for Claude in Slack) in the beta Claude Tag API. The first permits reading and the second permits making changes. They belong on an Enterprise Admin API key, supplied in the `ANTHROPIC_API_KEY` environment variable. The scopes are needed in addition to the general prerequisites of the API, which only Claude Enterprise organizations can use.